A property-management company plans an AI helper that works through maintenance requests over multi-step runs. Its developers write C# and have pencilled in a layer of hand-written HTTP calls, on the guess that their usual Claude library covers only single messages.

The guess is wrong: the official Anthropic C# SDK supports Managed Agents, which is a beta feature of Claude Platform. Its entry points sit under `client.Beta` on the `AnthropicClient`. The team works with agents through `client.Beta.Agents`, with sessions through `client.Beta.Sessions`, and with environments through `client.Beta.Environments`, and related namespaces cover the rest.

These are separate from `client.Messages`, the path for ordinary Messages API calls, which explains why a search there turns up nothing. The hand-written layer can come off the plan, and the plan should record that Managed Agents is in beta.